**Limiting escape damage and cross-container attacks**

Two further risks can be addressed when hardening the Docker container of a Claude Code or Agent SDK agent. The first is an attack that crosses between containers, which is prevented by isolating inter-process communication with `--ipc private`. The second is the harm done if something escapes the container. That harm is smaller when root inside the container corresponds to an unprivileged host user, a mapping that needs configuration of the Docker daemon and is provided by `--userns-remap`.